# Review checklist: the stream accumulator in the Anthropic Ruby SDK

The accumulator in the `anthropic` gem folds streaming events into a single message. CLAUDE.md in anthropics/anthropic-sdk-ruby lists four streaming assumptions that don't hold, and says each has bitten the accumulator at least once. Much of this logic exists twice, once for GA and once for beta.

- [ ] **The result equals the non-streaming `Message`.** This has to be true for GA and for beta. Every field of `RawMessageDeltaEvent`/`MessageDeltaUsage`, and of their `Beta` twins, gets folded in, and both `resources/**/streaming_test.rb` suites test it.
- [ ] **Each arm names both classes.** `MessageStream` uses arms of the form `Models::X | Models::BetaX`. An arm that lists only `Models::X` does nothing on a beta stream and gives no error.
- [ ] **Delta fields are copied only when present.** Passing `nil` to a generated setter poisons that field, and the next typed read raises. A `nil?: true` declaration on the field does not prevent this.
- [ ] **Blocks are not all treated like text.** Some content blocks are already complete at `content_block_start`. Others, compaction being the named example, come as a placeholder followed by one delta.

A further check comes from the guidance on unrecognized data:

- [ ] **Fallback arms are no-ops unless the stream is genuinely malformed.** Hand-written code should handle what it recognizes and let everything else pass through. CLAUDE.md singles out `MessageStream`, the tool runner and middleware, because an exception raised in any of them tears down the caller's response.